To make Claude act the same way across many Slack channels, change the value once on their workspace. Channels with no value of their own pick it up, while a channel that sets one uses its own. The exception is instructions, where both the workspace's text and the channel's text apply. These rules cover Claude Tag workspace settings in the beta, Claude Enterprise-only Claude Tag API.